Pseudocode by itself, or a design document containing no code, cannot get a Model Context Protocol (MCP) Specification Enhancement Proposal (SEP) accepted. Working code is needed, though it does not have to reach production quality. An author can supply a reference server or client, integration tests exercising the proposed behavior, a standalone proof of concept of the key mechanics, or a branch or fork of an official SDK that implements the proposal. Any one of these counts as the SEP's working prototype.